A platform lead at a logistics company has a check that stops a disruptive deploy command, and she worries that an add-on somebody installs in Claude Code could get to the call first and answer it.

The place for that check is a `PreToolUse` hook in Claude Code's managed settings. During a tool call, mods handle the `tool.call` event in a chain, and `PreToolUse` hooks configured in settings files run at fixed points around it. Those from managed settings run before the first mod's `tool.call` hook. When a managed hook blocks the call, no mod's `tool.call` hook runs for that call.

The early position belongs to managed settings alone. `PreToolUse` hooks from any other settings file, or from a plugin's `hooks/hooks.json`, run only after the last mod calls `next`, the function that passes the event along.